**Checking session spend when paying per token in Claude Code**

A developer paying per token for Claude Code may want to know how much the present session has cost before continuing a long task. Since an API key account is charged for everything it uses with no hard stop, that figure keeps climbing as work goes on. To see the running spend for the current session, the API key user types:

```
/cost
```